A teaching fellow is preparing notes for the professor she assists. Their clinic helps parents in custody disputes and people sued over debts, and she wants to see which paperwork the plugin treats as typical for that work.

Anthropic's claude-for-legal repository answers this in the `cold-start-interview` skill, the one-time setup for its legal-clinic plugin. The skill's table of common documents gives these rows:

- **Family:** protective order petition, custody motion and financial disclosure.
- **Consumer:** debt validation letter, FDCPA demand and answer to collection suit.

In Part 5 of the interview, Claude asks the professor to name the 3-5 documents students draft most often per practice area, and the documents named become templates for the `/draft` command. The fellow can compare the rows with the clinic's own files beforehand, but the supervising attorney must run the interview, because the skill stops and redirects anyone else.